**Inherited a project that calls Claude via Google Cloud. Where does the subscription live?** *The previous owner left no notes. All I know is that it's the Anthropic managed offering.*

Look in Google Cloud Marketplace, at https://console.cloud.google.com/marketplace. Claude Models on Google Cloud (Anthropic managed) is bought there through a listing of the same name, and Marketplace is also where you manage the subscription and its billing afterward.

If something about the billing needs a person to sort it out, contact Google Cloud Support at https://cloud.google.com/support. Anthropic runs the Claude API behind this offering, but billing issues are Google Cloud Support's area. Anthropic Support is the contact for Claude itself, including models, API errors, and rate limits.